**Grouping hook callbacks under one timeout (TypeScript Agent SDK)**

Several hook callbacks in the TypeScript Agent SDK can sit in one configuration object with a single time limit. The callbacks go in the mandatory `hooks` array. The limit goes in `timeout`, measured in seconds and covering all the hooks in that object. A `matcher` string and an `onFailure` setting may be added or left out. An object of this shape is a `HookCallbackMatcher`.

```typescript
function group(first: HookCallback, second: HookCallback): HookCallbackMatcher {
  return { hooks: [first, second], timeout: 30 }; // 30 seconds
}
```